**`CLAUDE_CODE_CLIENT_KEY_PASSPHRASE` in Claude Desktop on 3P**

`CLAUDE_CODE_CLIENT_KEY_PASSPHRASE` supplies the passphrase for an encrypted client private key. It is needed when Claude Desktop on third-party (3P) connects to a gateway that requires mutual TLS (mTLS) and the PEM key file is encrypted. Set it in Claude Code managed settings, in addition to `CLAUDE_CODE_CLIENT_CERT` and `CLAUDE_CODE_CLIENT_KEY`. Be aware that the settings hold the passphrase in plain text that the device's users can read.